**Q: We limit SSH by role for Claude Science, and our staff connect through a proxy that strips some browser headers. The role limit still holds now that the standalone app has closed, right?**

Not on older Claude desktop app versions. For members who connect through a proxy that changes or removes standard browser headers, and for members of HIPAA organizations, versions earlier than 20.35637.0 stopped applying the role-based SSH limit when the standalone Claude Science app closed. Have those members update to version 20.35637.0 or later once it's available.

Until they update, an Owner can turn off **SSH** for the whole organization in **Organization settings > Claude Science**. That setting controls whether members can connect a server or cluster over SSH, where shell commands run with no sandbox.